Asana service account tokens are the wrong credential for the Claude Tag Asana connector. They carry organization-wide access, and Asana's own guidance is to avoid them. The connector should instead receive a personal access token created from an Asana seat dedicated to Claude, with that seat limited to the projects and teams Claude needs. This applies on every Asana plan.